A backend developer at an ad network pasted his company's creative policy into a prompt with the instruction "make these into rules". Before running it, he realizes that nothing tells the model which fields his system has or what a rule should look like.

The Python notebook "Content policy enforcement with Claude" in the Claude Cookbook shows what such a prompt needs. Its compiler prompt, which has Claude turn policy prose into JSON rules, carries three things. The first is the extraction schema, which defines the typed fields pulled from the content. The second is the context schema, which describes placement details that extraction can't know; for the guide's synthetic ad domain these are `country`, `state`, `channel` and `advertiser_tier`. The third is the rule-format spec with six compilation rules, such as "never invent fields". Both schemas are passed in with the policy text:

```python
compiled, attempts = compile_policies(policies, schema, context_schema)
```